**Question:** I set `medium` effort expecting "medium thinking, every time." Some replies have no reasoning at all. Misconfigured?

**Answer:** Your setup is fine. Under adaptive thinking, where Claude chooses for each request whether to reason, both lower effort levels allow skipping. At `medium`, Claude thinks a moderate amount and can pass over routine questions without thinking. At `low`, it thinks as little as possible and drops thinking where speed matters most.

One pitfall applies to both levels. If your prompt asks Claude Opus 5.6 for only a number, at `low` or `medium` it occasionally skips steps and gets the calculation wrong. Having the model work out its calculations prevents that.